The cookbook-audit style guide in anthropics/claude-cookbooks shows the model name stored in a constant called `MODEL` during notebook setup. Its good setup example includes a comment that gives the reason:

```python
# constant model name is easier to change 
MODEL = "claude-haiku-4-5"
```

The guide's setup template follows the same practice with a different model, defining `MODEL = "claude-sonnet-5-5"` just before it creates the client with `anthropic.Anthropic()`.